**The scan never got to the contents of the files**

An archive that the content scan rejects or cannot process leaves a plugin version with no check of its files' contents at all. The remedy is to repair the archive, since scanning the same one again brings no improvement. Very repetitive content is one known cause. You can recognize this case in the Plugins API by a `content_scan` object whose `status` is `errored` and whose `reason` is `scan_invalid_archive`.